Features disabled under Zero Data Retention (ZDR) for Claude Code on Claude for Enterprise, such as cloud sessions, Remote Control and `/feedback`, are blocked in the backend no matter what the client displays. One of them may still show up in the Claude Code terminal during startup. Trying to use it returns an error indicating that the organization's policies do not allow that action.